C2PA Content Credentials, in signed form, are carried by a defined group of downloads from the Claude Files API. The behavior holds on the Claude API, for supported image, video and audio files that Claude produced with the code execution tool. Files that skills created belong to this group too. The credential is present on the file when you download it, and it can be verified.